**Q: I've been capping my AskUserQuestion prompts at four choices. Is that the recommended ceiling?**

Yes. For Claude Code slash commands that use AskUserQuestion, the tool for multiple-choice questions, the command-development skill in Anthropic's plugin-dev plugin recommends 2-4 options, "Not too few, not too many."

The count is one of five option-design points. Labels should be specific, clear names. Descriptions should be informative and explain what each option does. Trade-offs should be shown so that the user understands the implications of a choice. Detail should be consistent, with all options explained equally. One option from the skill's own examples pairs the label `JWT` with the description "Stateless, good for APIs".